**Q: Before promoting our prototype, I want to write down its failure modes. It's the basic Python stream-and-match loop for Claude Managed Agents custom tools. What breaks?**

You mean a loop of this shape, which answers `agent.custom_tool_use` events as they arrive:

```python
with client.beta.sessions.events.stream(session.id) as stream:
    for event in stream:
        match event.type:
            case "agent.custom_tool_use":
                ...
```

Its known gaps are these:

- A dropped stream isn't handled.
- A process restart isn't handled.
- An error raised by a tool stops it.
- A failed send stops it.
- When an interrupt closes a call before the tool starts, the tool still runs.

The async reference custom tool loop handles every item by keeping each call's state from the session's own events and retrying failed sends. It requires Python 3.11 or later and `anthropic` 2.19.0 or later.